**I signed up for my first half marathon and heard the athletedata plugin can tell me whether my goal is realistic. True? And does it look at recovery too?**

Yes on both counts, going by the athletedata listing in the Claude marketplace. Claude can assess whether a marathon, half or Ironman goal is realistic in the time you have. For recovery, it looks at sleep, HRV (heart rate variability), resting heart rate and readiness, and it compares them against your own baseline. The listing adds one more view that bears on a race build-up: how your training time splits across easy and hard efforts.